**Enabling one or more beta features in a Claude API request**

To use a beta feature of the Claude API, send the beta's name with the request. Suppose a Messages API call needs both the Model Context Protocol (MCP) connector and some other beta feature: both names go in a single list, with a comma between them. A request needing only the connector sends one name, for example `mcp-client-2026-11-21`. In either case, the HTTP header that carries the names is `anthropic-beta`.